Sofia noticed that an option she used to see in Claude Code, signing in through the Console without a key, disappeared in one project and remained in others. A teammate had recently edited that project's settings.

The likely edit is `forceLoginMethod`, the key that restricts which kind of account can log in. Setting it to `"claudeai"` in any settings file has a second effect: Claude Code stops offering the keyless Console sign-in in the sessions that file applies to.

```json
{
  "forceLoginMethod": "claudeai"
}
```

The `"console"` value does not remove that option. With `"console"` alone, people can still reach the keyless sign-in after a failed login. Another key could also explain what Sofia saw: setting `forceLoginOrgUUID` in any settings file likewise stops Claude Code offering the keyless Console sign-in in the affected sessions.